The `jsonschema` crate, declared at version `"0.59"`, has one job in the Rust MCP (Model Context Protocol) client tutorial of docs version 2026-07-28: it validates structured tool results against the schema that the tool declares. The client imports the crate's `Validator` type and keeps one compiled validator for each tool that has an `outputSchema`, stored by tool name.

```rust
use jsonschema::Validator;
```

```rust
output_schemas: HashMap<String, Validator>,
```